**Recognizing the re-run of an interrupted turn**

After a host restart interrupts a turn, the turn's automatic re-run can be recognized in the TypeScript Claude Agent SDK. Version 0.3.268 made the re-run's `user_message_uuid` point to that turn's last user prompt, and it marked result, stream-event and assistant messages with a new field, then used for that case alone: `resume_reason`. With partial messages on, 0.3.269 placed this field, `user_message_uuid` and `user_message_uuids` on both the first stream event and the first complete assistant message. In 0.3.290 the fields also began covering a restarted worker's resume from tool calls in flight or from a permission answer.